A finance systems administrator at a logistics firm has data in four places and needs to know which ones Claude can reach. Claude's connectors, which give it access to tools a team already uses, include these finance options:

- NetSuite provides general ledger (GL) detail, balances, and budget lines for close and variance questions.
- Ramp provides spend data, useful for a closer look at a variance.
- Microsoft 365 provides workbooks, templates, and past commentary kept in SharePoint or OneDrive.
- Snowflake provides actuals and budget tables when finance reports from a data warehouse.

She should connect the ledger first and the file storage second. A sister company that keeps its books in QuickBooks, Xero, or another system can browse all finance connectors to look for its own. In each tool, Claude works through the user's account with that user's access.